# Pairing session: a forecast for the wrong city

Two engineers are reading logs from a travel app that uses a Claude Sonnet model through the Messages API with `tool_choice` left at `auto`.

**Priya:** The user typed only "What's the weather?" and Claude sent this.

```json
{
  "type": "tool_use",
  "id": "toolu_01A09q90qw90lq917835lq9",
  "name": "get_weather",
  "input": { "location": "New York, NY", "unit": "fahrenheit" }
}
```

**Marcus:** Our tool requires `location`, and the prompt had none. Claude can guess values in that situation, Sonnet particularly. Sonnet might ask the user, more so when it's prompted to think before outputting a tool request, but it might also infer something reasonable.

**Priya:** Would Opus stop and ask?

**Marcus:** Claude Opus is much more likely to recognize the missing parameter and request it. There's no guarantee, though, especially with vaguer prompts or less capable models.

**Priya:** Our system prompt says "Always call a tool first before responding."

**Marcus:** That's the strong form. "Use the tools to investigate before responding." is the lighter nudge that still raises tool use. "Use your judgment about whether to call a tool or respond directly." keeps triggering conservative. Those sentences steer how readily Claude calls tools, so we should choose one on purpose.

**Priya:** And the rest falls to us?

**Marcus:** For a tool we define, yes. The schema and description are ours, and our application runs each call. It parses the `tool_use` block, builds the `tool_result` and deals with errors, so the location passes through our code before any lookup happens.